A translator's laptop keeps rejecting the Claude installer, and technician Kofi reads the message: "Installation failed: AddPackage failed with HRESULT 0x80073CF6."

An earlier Claude Desktop for Windows install or update didn't finish cleanly and left the package partially registered, so Windows can't register the new one. Kofi should warn the translator first: on a device in this state, the installer's automatic repair removes the previous package's local app data, including app settings, the saved sign-in, and any files saved only inside Cowork. Chat history and files in the user's own folders aren't affected.

He restarts the device, since a pending removal often completes on restart, and runs the current installer elevated. If the same error returns, he contacts Support with the ClaudeSetup.log file from the user's Temp folder. IT then needs to recover the device in system context, following steps Support provides.